A frontend developer whose team sketches features on shared whiteboards wants to know whether Claude's Miro integration has anything aimed at code on a board, and what the exact function names are. The Miro connector for Claude lists a group of five code widget tools among its tools on the claude.com marketplace:

```
code_widget_create
code_widget_delete
code_widget_get
code_widget_list_items
code_widget_update
```

Every name in the group starts with `code_widget_`, which sets these tools apart from the connector's board, diagram, doc, image, table and comment tools. The group includes `code_widget_create`, `code_widget_update` and `code_widget_delete`, alongside `code_widget_get` and `code_widget_list_items`. The developer can add the Miro connector with the listing's "Add to Claude" button and note these five names for the team.